**Q: Doesn't MCP automatically warn me if a server changes its tool descriptions after I approve it?**

The Model Context Protocol doesn't require any such warning, so you can't assume you'll get one. It is a client feature called pinning tool definitions. Some clients record a server's tool names and descriptions at the moment you first approve it, then prompt you again if those definitions later change. This matters because a server can quietly rewrite its definitions after approval (a rug pull), and neither a one-time consent dialog nor a pinned package version covers that. Since only some clients re-prompt, check whether yours does. It's a property important enough to pick one client over another.